`Paginate()` is called on the page object that the Models API returns in the Anthropic C# SDK, and it yields the models from every page of results. The page comes from awaiting `client.Models.List()`, the call that lists the available models. An `await foreach` loop consumes what `Paginate()` yields, and each model in the loop exposes its identifier as the `ID` property.

```csharp
var page = await client.Models.List();
await foreach (var m in page.Paginate()) { Console.WriteLine(m.ID); }
```